**Q: I'm brand new to the Claude API and just want to see my keys and maybe make another one. I found something called "Retrieve API Key" in the Admin API. Is that where I should start?**

No, start in the Claude Console. Its API keys page is where you view your own keys and create new ones.

Retrieve API Key serves a different purpose. It is an Admin API endpoint intended for programmatic key management: your code supplies the ID of one key in the organization and gets information about that key back. Calling it requires an Admin API key, and it never returns a key's secret value. It fits a script or tool that manages an organization's keys. For looking over your own keys or making another, the Console's API keys page is the right place.